Before making its first call through the CAD connector, Claude is meant to read how that connector behaves and which backend stands behind the interface. In the Claude for Manufacturing plugin, the `design-space-explore` skill, whose only CAD backend is Autodesk Fusion on the desktop, schedules this reading for Step 1 of its procedure. The file that holds the information is `reference/cad-adapter.md`.